A quiz bowl league is generating background notes on a classic Russian novel, one note per coach's question. Its developer wonders which settings should differ from question to question when they all go to Claude in one job.

Anthropic's Python example of a Message Batch (an asynchronous group of Messages API requests) with prompt caching varies just two things: the `custom_id` that labels the request and the user question in `messages`. The model `claude-opus-5-6`, `max_tokens=16000` and the `system` blocks stay the same from the first request to the last.

```python
message_batch = client.messages.batches.create(
    requests=[
        Request(
            custom_id=f"analysis-{i}",  # varies
            params=MessageCreateParamsNonStreaming(
                model="claude-opus-5-6",
                max_tokens=16000,
                system=shared_system,
                messages=[{"role": "user", "content": question}],  # varies
            ),
        )
        for i, question in enumerate(questions)
    ]
)
```

Here `shared_system` is a list of text blocks, and the block containing the novel carries `"cache_control": {"type": "ephemeral"}`.